**Bundle plugin management: two considerations**

Bundle plugin management in the Claude Tag API (beta, Claude Enterprise organizations only) reads and changes the plugins that a Claude Tag Bundle loads into Claude's sessions in Slack. It comes with two points to plan for. First, a key can add code to sessions: `write:claude_tag` alone lets an Enterprise Admin API key add a plugin, so limit who holds such a key. Second, some organizations can't add plugins. The group concerned is organizations with restricted changes, which includes ones that store data outside the US.